**Q: Our metrics split failed Compliance API session reads into a 400 bucket and a 404 bucket. What sends a bad session ID to one or the other?**

The shape of the ID decides it. Local sessions, which run on users' machines, use `clls_` identifiers. Remote sessions, which run in the cloud, use `cse_` identifiers. When the ID passed to a local session endpoint is not a well-formed `clls_` identifier, or the ID passed to the remote messages endpoint is not a well-formed `cse_` identifier, the response is 400 Bad Request. Fix the request before resending it.

A well-formed ID that matches no session your key can read gets 404 with the type `not_found_error`. The message is `Local session not found.` or `Remote session not found.`, depending on the endpoint.